**Provenance rules for URLs in Claude's web fetch tool**

Web fetch is a server-side tool in the Claude API that retrieves the full content of webpages and PDF documents. For security reasons it performs URL validation: before retrieving anything, it requires that the address has already appeared in the conversation context. Where the address appeared matters as much as whether it appeared.

Three places qualify by default. The first is a user message. The second is the result of a client-side tool, meaning a tool that your application runs and whose output you send back. The third is the result of an earlier web search or web fetch call.

Several other places do not qualify. An address found only in Claude's own output cannot be fetched. Neither can an address found only in the system prompt, although repeating it in a user message makes it fetchable. Server-side tools other than web search and web fetch also contribute nothing: a link returned by code execution, the MCP connector, or tool search is not an allowed source.

A second rule looks at the contents of the URL. When an address appears to carry a credential, such as an API key or a password, the tool refuses it with `url_not_allowed` unless that credential also appears in the system prompt or in the text of a user message.

The two rules trust different places, as this table shows:

| Place | Makes a URL fetchable | Makes a credential acceptable |
|---|---|---|
| User message | Yes, by default | Yes |
| System prompt | No | Yes |
| Client-side tool result | Yes, by default | No |

Placing the full URL in a user message satisfies both rules at once.